Sam builds handmade bicycle bags and will release a new model in limited numbers. He wants a single web page where interested riders can leave their address to be first in line, and he has neither the words nor a structure for it.

The `email-signup-landing-pages` skill, part of the Email List Growth - Automations.app plugin in the Claude marketplace, fits this task. According to the listing, it drafts an email signup landing page for a newsletter, waitlist, resource, course or campaign. A landing page is a page built around one action, here the signup, and Sam's case is a waitlist.

The draft includes four parts: copy, layout, a thank-you page and measurement. That gives Sam the wording, the arrangement, the page riders see after joining and a way to track results. He adds the plugin from its listing with "Add to Claude".